A lean unicorn, meaning a billion-dollar startup, with just 10 people used to be a scrappy underdog story and is now a deliberate plan of action. Meanwhile, production applications are being shipped by founders with no experience writing even one line of code. Both observations come from the chapter "The startup lifecycle, rebooted for 2026" in Anthropic's Founder's Playbook, which presents them in support of its view that AI is changing the way startups get built.